# Glossary: five terms whose meaning depends on the Managed Agents environment type

Claude Managed Agents (beta) runs an agent's tools in an environment. In a `cloud` environment Anthropic runs the container. In a `self_hosted` environment the container is yours, and a worker process that you run executes the tool calls.

**Built-in tools.** The bash, file and code tools that the agent calls. A `cloud` environment provides them through `agent_toolset_20260401`. On `self_hosted` they come from your worker: the `EnvironmentWorker` default, `beta_agent_toolset(env)`, or the fixed set of the `ant` CLI.

**Skills download.** The step that copies the agent's skills into the sandbox. It happens automatically on `cloud`. On `self_hosted`, `EnvironmentWorker` or `AgentToolContext` fetches skills into `{workdir}/skills/`, and the fetch needs both `client` and `session_id`.

**Memory mount.** The directory where a `memory_store` resource appears. Anthropic gives `cloud` containers a live FUSE mount at `/mnt/memory/<name>/`. A self-hosted sandbox holds a downloaded copy at `/mnt/memory/<store-name>/`, which the SDK's `EnvironmentWorker` syncs on an interval.

**CLI worker.** The pre-built worker started with `ant beta:worker poll`. It serves a self-hosted environment with its fixed tool set and does not mount memory stores. For those you need `EnvironmentWorker` in Python, TypeScript or Go, since the C#, Java, PHP, Ruby and Rust SDKs lack that support.

**Vault `environment_variable` credential.** A secret that is substituted into outbound traffic at Anthropic-managed egress. It works on `cloud`. It is not yet supported on `self_hosted`, where egress belongs to you and Anthropic has no point at which to substitute the value. MCP credentials or a host-side custom tool fill that role for self-hosted sessions.